**What has to be true before Anthropic can assume the transcripts or review role in my customer's AWS account?**

Every condition in the trust policy's allow statement must hold. In the Enterprise Frontier Safeguards (EFS) Amazon S3 Terraform file for a customer-held bucket, both roles allow Anthropic's `sts:AssumeRole` call only under this condition block:

```hcl
Condition = {
  StringEquals = {
    "aws:PrincipalOrgID" = local.anthropic_aws_organization_id
    "sts:ExternalId"     = local.external_id
    "sts:SourceIdentity" = each.value.source_identities
  }
  ArnLike = {
    "aws:PrincipalArn" = each.value.caller_pattern
  }
  ArnNotLike = {
    "aws:PrincipalArn" = local.pathed_roles
  }
}
```

The AWS organization ID, external ID and source identity all need to match. The caller's ARN must fit the pattern set for that particular role and stay outside the pathed-roles pattern. A companion statement permits `sts:SetSourceIdentity` with identical checks, except that it leaves out the external ID.